**Seeing who still has to approve a GitHub pull request**

A team may want each pull request to show whose approval is still missing, based on a per-path count of approvers and on limits for where Claude can approve. Those settings go in a policy file kept in the repository, and the pull request check that follows the file is Claude Approvals, a Claude Ship feature in public beta on Team and Enterprise plans. Someone who wants to change permission prompts inside a Claude Code session needs the Claude Code permission settings instead.